**Channel `userConfig` with a sensitive token in a Claude Code plugin**

A `userConfig` block inside a `channels` entry makes Claude Code prompt for values and substitute them into the `env` of the MCP server that the channel binds to. This manifest binds a channel to the `telegram` server and asks for a bot token. With `"sensitive": true`, input is masked and the value is kept in Claude Code's credential store.

```json
{
  "mcpServers": {
    "telegram": {
      "command": "node",
      "args": ["${CLAUDE_PLUGIN_ROOT}/server.js"],
      "env": { "BOT_TOKEN": "${user_config.bot_token}" }
    }
  },
  "channels": [
    {
      "server": "telegram",
      "displayName": "Telegram",
      "userConfig": {
        "bot_token": {
          "type": "string",
          "title": "Bot token",
          "description": "Telegram bot token",
          "sensitive": true
        }
      }
    }
  ]
}
```